**Worked example: voice mode on a phone at a crowded train station**

Marta is waiting for a train and wants to talk through her trip with Claude. She uses voice mode, the spoken conversation feature, in Claude Mobile, which is available for iOS and Android.

She opens the Claude app and finds the text input field. Next to the microphone icon sits a sound wave symbol, which is the voice mode icon. She taps it, chooses one of the offered voices, and starts speaking.

The platform is loud, and Claude has trouble telling her voice from the people nearby. Marta switches from the default hands-free mode, in which Claude listens continuously, to push-to-talk mode. Now she holds a button while she speaks and lets go when she has finished. Controlling when Claude listens makes this mode more reliable on busy streets, in crowded rooms and near other conversations.

She would like a different voice at a slower pace. While still in voice mode, she taps the gear in the top right corner and selects a voice and a speed. On an iPhone, the gear is at the bottom left in some chats. Each language comes with its own voices.

Marta has never chosen a voice language, so voice mode may start in her device's language. She asks Claude aloud to switch to Italian, one of the non-English languages, which are in beta. Had she already chosen a voice language in settings, changing the app's display language would have left that choice untouched.

Later she needs to speak in person with a conductor whose language she doesn't know. For that she can use live translation on her phone.